**Call count went up and spending went down**

Anthropic observed this pattern when a user message asked the advisor model directly to keep its guidance under 80 words: the executor model called for advice more frequently, and overall cost still fell because the answers were shorter. The request works best next to system prompt guidance on when to consult, either the suggested system prompt for coding tasks or, where it has replaced that prompt, the alternative Haiku block written for coding workloads. The feature involved is the advisor tool, type `advisor_20260301`, in beta on the Claude API.